For one test run, the Ruby developer behind an astronomy club's newsletter generator wants no switching to backup models, so she can see which prompts Claude declines. Her configuration has two lists, and she isn't sure which one to clear.

Both belong to the client-side refusal fallback middleware (beta), and emptying them does different things. An empty fallback list turns the middleware off, which is what she wants.

An empty `betas` list, an option in Python, TypeScript, C#, Java and Ruby, does something else. The middleware then adds no betas to requests, dropping the default `fallback-credit-2026-07-01`, and refusals arrive without a credit token, the token that the middleware would otherwise send with a retry. Non-streaming refusals are still retried in that case. She should clear the fallback list and leave `betas` alone.